**Q: What's the fastest way to check my change to anthropic-sdk-rust, and do I need a mock server running?**

For a quick check, the repository's CLAUDE.md says to call these tools directly:

```
cargo fmt
cargo clippy
cargo test
```

The scripts `./scripts/lint` and `./scripts/test` cover more, because they also run without the default features. The README's examples compile as doc tests, and so do the ones in doc comments.

Only `tests/resources` needs the mock server, and everything else in `tests/` needs nothing running. You can set `SKIP_MOCK_TESTS=true`, but be aware that the tests in `tests/resources` then return at once and check nothing.